**Leftover `/workspace` files pile up on our Docker Compose host for self-hosted Claude Managed Agents. Would moving to Kubernetes make them vanish when a session is deleted?**

Not necessarily. On Kubernetes, a session's `/workspace` volume can stay after you delete the session, so the data can linger there too.

On Docker Compose, each session's `/workspace` files sit in a volume on the Docker host until the stack removes that volume. A stopped stack removes no volumes, so the files remain for as long as it's down. While they exist, everyone in the host's `docker` group can read them, including clones of private repositories.